# Decision Guide: Update in Place or Start a New Session?

Claude Managed Agents attaches both vaults (containers of credentials) and the model at `sessions.create`. The road trip planner quickstart in `anthropics/claude-quickstarts` shows which changes follow from that rule.

**You want a different model or a different vault.** Start a new session. This is why the app's model picker begins a new trip. The picker overrides the planner only; the reviewer thread always runs the reviewer agent's stored model.

**You want to change a credential in a vault the session already holds.** Update it in place. With `$vault` holding the vault's ID and `$nps` the National Park Service credential's ID, this restores header injection:

```bash
ant beta:vaults:credentials update \
  --vault-id "$vault" \
  --credential-id "$nps" \
  --auth '{type: environment_variable, injection_location: {header: true, body: false}}'
```

`header` and `body` are the only flags. A vendor that takes keys solely as query parameters cannot use an environment variable credential, because `?api_key=...` is never substituted; an NPS request in that form carries the placeholder.

**You edited an agent, environment or vault file.** Re-run `./agents/setup.sh`. It runs `ant apply` for the planner, reviewer, environment and vault, but does not touch live credentials, which it created once on the first run.

**You need to rotate a vendor key.** Update `secret_value` with `ant beta:vaults:credentials update`, or run `./agents/teardown.sh`, which archives sessions and everything in `claude-lock.json` and then removes that file, and set up again.

**You want more helper agents.** The coordinator's roster is flat: 1 to 20 entries, with a depth limit of 1, so a roster agent cannot have its own roster.